# Decision guide: limiting Claude Tag in Slack group DMs

A group DM is a Slack direct message among several people. Claude Tag gives it no scope (settings of its own, as a workspace or channel has), so all group DMs in a workspace are controlled together. Match your goal to one of these cases.

**You want Claude off in one particular group DM, or a bundle attached to it.** Neither is possible. In group DMs, Claude works with the bundles, instructions, and repositories on the workspace's page and on the **Slack** page.

**You want Claude out of all group DMs and can give up one-to-one DMs.** Turn off **Allow direct messages**. An Owner goes to `claude.ai/admin-settings/claude-tag`, selects **Edit** on the **Direct messages** row, and flips the toggle in the dialog, where it saves at once. If **Edit** is unavailable, check **Enable Claude Tag in Slack** on that page, because **Edit** can't be used while that switch is off.

**You want Claude out of all group DMs and can give up some channels.** Turn off the **Enable Claude Tag** switch that covers the workspace. Channels that follow that switch lose Claude as well.

**You want group DMs off with no side effects.** No setting covers group DMs alone, so one of the two costs above is unavoidable.

**You want to narrow who can ask.** Use the restriction toggle under **Access** on the **Advanced** tab of **Claude's access > Channels > Slack**. It is labeled **Restrict to roles with Claude Tag access** on the Enterprise plan and **Restrict to your organization** on the Team plan, and it applies in group DMs. Left off, it lets a member with no connected Claude account ask in a group DM, free of the limits placed on such members' one-to-one DMs.